Sometimes a Managed Agents session has already been created when a developer finds that the agent needs another file. The file can be given to that open session as a resource, and the attachment gets its own identifier, which looks like `sesrsc_01ABC...`. With the Claude PHP SDK, the call for this is `add` on `$client->beta->sessions->resources`, part of the beta namespace. Below, `$file` is a previously uploaded file and `$session` is the open session.

```php
$attached = $client->beta->sessions->resources->add(
    $session->id,
    type: 'file',
    fileID: $file->id,
);
echo $attached->id . "\n";
```